**Reading an environment's networking mode in old and new records**

Older records in the Claude Compliance API activity feed may give an environment's networking mode as `"custom_only"` or `"package_managers_and_custom"`, which were earlier forms of `limited`. The other possible modes are `"limited"`, `"unrestricted"` and `"unspecified"`. These strings fill `previous_value` and `current_value` on an entry written when the mode, the host allowlist, or the permission for package-manager or MCP server egress changes. That entry is the `Network` object, `type` `network`, inside the `updates` array of an `environment_updated` activity.